**Worked Example: Reading `joinSession` Line by Line**

The video-sdk skill of the Zoom plugin (partner-built/zoom-plugin in anthropics/knowledge-work-plugins on GitHub) gives a Swift example for joining a Zoom Video SDK session from a macOS app. It is called the macOS Session Join Pattern, and the whole function reads:

```swift
func joinSession(sessionName: String, userName: String) async throws {
  let token = try await tokenService.fetchVideoToken(sessionName: sessionName, userName: userName)

  try videoSDK.initialize(with: initParams)
  videoSDK.delegate = self

  try videoSDK.joinSession(
    sessionName: sessionName,
    userName: userName,
    token: token
  )

  try videoSDK.videoHelper.startVideo()
  try videoSDK.audioHelper.startAudio()
}
```

*The first statement* obtains the token. It passes the session name and user name to `tokenService.fetchVideoToken` and stores the result in `token`. This is the only line that uses `await`, and it runs before anything is done with `videoSDK`.

*The next two statements* prepare the SDK. `videoSDK.initialize(with: initParams)` initializes it, and `videoSDK.delegate = self` makes the enclosing object its delegate. The delegate assignment is the one statement in the body without `try`.

*The join call* follows. `videoSDK.joinSession` receives three labeled arguments: `sessionName`, `userName` and `token`. The first two are the function's own parameters, the same values already sent to the token service, and the third is the token fetched at the top.

*The last two statements* turn on media once the join call has been made. `startVideo()` is called on `videoHelper`, and `startAudio()` is then called on `audioHelper`.

The objects `tokenService`, `videoSDK` and `initParams` are used inside the function but are not defined in it.